Keeping a Zoom WebSockets integration dependable while it runs takes reconnect logic with backoff, plus handling for heartbeat/ping-pong and for the lifecycle events of the connection. One further measure applies if several workers are running: duplicate consumers have to be prevented. The partner-built Zoom plugin for Claude, published in anthropics/knowledge-work-plugins, recommends these measures in the fourth step of its "WebSockets 5-Minute Preflight Runbook", headed "Confirm Runtime Reliability".